# The Anthropic SDK for TypeScript in brief

The Anthropic SDK for TypeScript is a library that gives applications access to the Claude API. Despite the language in its name, it serves JavaScript programs as well as TypeScript ones, and it is meant for code that runs on the server side.

The shape of a basic exchange is small. A program builds a client, awaits `client.messages.create`, and reads the result:

```js
import Anthropic from '@anthropic-ai/sdk';

const client = new Anthropic({
  apiKey: process.env['ANTHROPIC_API_KEY'],
});

const message = await client.messages.create({
  max_tokens: 1024,
  messages: [{ role: 'user', content: 'Hello, Claude' }],
  model: 'claude-opus-5-6',
});

console.log(message.content);
```

Three parameters appear in this request. The `model` field names the model, here `claude-opus-5-6`. The `messages` field is an array, and its one entry is an object with a `role` of `'user'` and a `content` string of `'Hello, Claude'`. The `max_tokens` field is set to 1024. Once the call resolves, the reply is available on the `content` property of the returned message.

Two licenses are relevant to anyone who uses or redistributes the SDK. The project as a whole is under the Apache License, Version 2.0. The MIT License, which the project used earlier, still governs any version that was released before the switch, along with third-party contributions that were merged before it.